# Five Claude Platform features: input, output and tools

Claude Platform gives programmatic access to Claude models, along with features that connect Claude to tools and data and control how it responds. Five of them can be sorted by the part of an exchange that they affect.

**Input.** *Vision* concerns what Claude can take in. A developer sends images, and Claude reads and analyzes them.

**Output.** Two features shape the response in different ways. *Structured outputs* governs its form: the developer supplies a JSON schema, and Claude's response follows it. *Effort* governs spending: it controls how many tokens Claude uses on a response, which trades thoroughness for token efficiency. A developer whose program must parse the reply needs structured outputs, while one who wants fewer tokens spent per reply looks to effort.

**Tools.** The remaining two let Claude work with functions outside the model. With *custom tools*, the labor is divided. Claude asks to call a tool, then the developer's own code runs it and returns the result. Claude does not execute a custom tool itself. The *MCP connector* serves tools that are offered by remote MCP servers. It connects Claude to those servers so Claude can call their tools, and the developer does not have to run an MCP client.

| Need | Feature |
| --- | --- |
| Analyze a photo or screenshot | Vision |
| Get JSON in a defined shape | Structured outputs |
| Balance thoroughness against token use | Effort |
| Let Claude request a function that your code runs | Custom tools |
| Reach tools on a remote MCP server | MCP connector |